**Q: Creating an extra IdP group for one two-team developer feels like overkill. Couldn't I just put both team groups in a single policy on Claude apps gateway?**

You can, but it opens billing far wider than you probably want. If one policy's `groups` lists both `team-platform` and `team-data` and allows both model ids, everyone in either team matches it, so anyone on either team can bill either team's Bedrock application inference profile. A dedicated group such as `team-platform-and-data`, with its own policy above the single-team policies in `gateway.yaml`, gives the choice only to the developers you add to it, while the rest stay pinned to their own team's id.